# How to Install Anthropic's Marketing Plugin and Draft a Blog Post

**Step 1: Install.** Add the marketplace first, then install the plugin from it.

```bash
claude plugin marketplace add anthropics/knowledge-work-plugins
claude plugin install marketing@knowledge-work-plugins
```

**Step 2: Record your brand standards.** Put your brand voice, style guide and target personas in a local settings file. Commands such as `/draft-content` and `/brand-review` can then apply those standards automatically, without prompting each time.

**Step 3: Request a draft.** The `/draft-content` command handles blog posts, social media, email newsletters, landing pages, press releases and case studies. The plugin's README gives this example, which supplies six details:

```
> /draft-content
Type: blog post
Topic: How AI is transforming B2B marketing
Audience: Marketing directors at mid-market SaaS companies
Key messages: AI saves time on repetitive tasks, improves personalization, requires human oversight
Tone: Authoritative but approachable
Length: 1200 words
```

**Step 4: Read the result.** According to the README, the command returns a structured draft with an engaging headline, an introduction with a hook, organized sections, SEO-optimized subheadings and a clear call to action. SEO stands for search engine optimization.

Alongside its commands, the plugin includes skills, each covering one marketing subject. The one on writing is `content-creation`, which holds content type templates, writing best practices by channel, SEO fundamentals, headline formulas and CTA (call to action) guidance. When a post belongs to a larger effort, the `campaign-planning` skill covers campaign frameworks, channel selection, content calendar creation, budget allocation and success metrics.